**An analogy: Claude's effort levels as time given to one consultant**

Picture a firm with a single consultant on retainer. For a quick question the client says "a few minutes is fine," and for a merger the client says "take what it needs." The consultant is the same person in both cases. The effort parameter on Claude Platform works this way: one model, told how many tokens to spend. More effort buys capability with tokens, and less effort trades some capability for speed and lower cost, with no change of model.

The general guide to the levels reads like a fee schedule:

- `low` suits simpler tasks that need the best speed and lowest cost, such as subagents.
- `medium` suits agentic tasks that balance speed, cost and performance.
- `high` suits complex reasoning, difficult coding problems and agentic tasks.

Individual consultants have their own working habits, and so do models. Where a model's recommended effort levels depart from the general guide, the model's recommendations win.

Claude Fable 5.2 shows why. It is built for demanding reasoning and long-horizon agentic work, supports `low`, `medium`, `high`, `xhigh` and `max`, and has an API default of `high`. Adaptive thinking is always on, so effort is the main control for thinking depth, latency and cost. Its recommendations hold for Claude Mythos 5.2 as well.

The analogy also covers a common surprise. Granting a consultant less study time doesn't shorten the report, whereas asking for a one-page summary does. On Claude Fable 5.2 and Claude Mythos 5.2, effort barely affects how long replies are. A developer who wants shorter, longer or differently toned replies from these two models should edit the prompt.